An email tells a procurement officer that her Claude plugin was turned down for the company library. She wants to know what went wrong and whether she gets another attempt.

Both answers are on the plugin's own page in the Claude apps. When an Owner denies a submission under the **Requires review** option of the organization's **Publishing** setting, the page shows the date and the reviewer's reason. **Publish to org** also becomes available again at the top of the page.

She reads the reason, revises the plugin to address it, and selects **Publish to org** to submit a new request. That request goes to an Owner for approval or denial, she can't approve it herself, and the decision arrives by email. Publishing is available on Team and Enterprise plans.